**The life of a policy in `openshell-policy`, in order**

This sequence follows one kind of Claude Managed Agent through the `openshell-policy` quickstart in anthropics/claude-quickstarts, which runs sessions in NVIDIA OpenShell sandboxes.

1. **Signing.** A person writes and signs `policy/profiles/<p>/ceiling.yaml`, which OpenShell terms a boundary policy. There is one such ceiling per kind of agent, and it caps the network access of all its sessions. An unsigned ceiling, or one altered after signing, is not accepted.
2. **Before a sandbox is made.** The starting policy file is proved to allow nothing outside the ceiling. The same proof guards each policy change in CI.
3. **After it is made.** The policy that the gateway produced is proved too. No worker is assigned until the policy passes.
4. **At every reuse.** The sandbox's current policy is proved again.
5. **Staging, called Discover.** The aim is to learn what the agent needs, so proposals are on. When blocked, the agent proposes a rule, and approval ("grow") requires the policy plus that rule to prove inside the ceiling.
6. **Adjusting the starting policy.** Still in Discover, "promote" and "shrink" convert what sessions used and stopped using into a diff of `policy.yaml` for a person to read and merge. Each promotion is proved against the ceiling. Each shrink is proved against the previous policy as well.
7. **Production, called Run.** The aim is now to hold the agent to what was agreed. Proposals are off, so a blocked agent remains blocked and reports it. The starting policy is frozen except for reviewed commits proved in CI. The dispatcher and audit collector run, and the reviewer only answers "no".

Throughout, one ledger gains a line for every proof, decision, stop and policy change. The connections that OpenShell allowed or denied are stored next to it, each with its session and agent.